The Helm chart for MCP tunnels on Claude Platform (research preview) defaults its audience to `api.anthropic.com`, written with no scheme. The audience is one of the values on which the setup component's OIDC JWT exchange with your federation rule can fail. When the rule's audience is `https://api.anthropic.com`, set `api.wif.audience` to that same value so that the chart and the rule agree.